# Briefing for administrators: Claude Code 2.1.290

Version 2.1.290 of Claude Code, Anthropic's agentic coding tool, included five changes that concern people who manage settings, infrastructure and network access for a team.

**Attachment setting.** A repository lost the ability to set `CLAUDE_CODE_DISABLE_ATTACHMENTS`. Neither `.claude/settings.json` nor `.claude/settings.local.json` in a repository can set it after this release. The shell, user settings and managed settings still can.

**Gateway database.** The Claude apps gateway's minimum supported PostgreSQL version went down from 14 to 11.

**GitHub hosts in cloud sessions.** Cloud sessions whose image has no GitHub CLI gained a built-in `gh api` in 2.1.288. In 2.1.290 that built-in began to refuse a host other than github.com when the host is set in `GH_HOST` or `GH_REPO`. To reach another host, use `--hostname` or a full URL. Requests to other hosts are noted on stderr.

**Connection scope in Claude Tag.** Creating a custom connection in an access bundle gained an optional Path prefixes field. With it, the connection's allow rule can cover only those paths instead of the whole host.

**Managed Agents examples.** The examples in the `claude-api` skill were revised in two ways. They turn off the web tools unless the agent needs them, and they use the `auto` permission policy.

Teams that kept `CLAUDE_CODE_DISABLE_ATTACHMENTS` in a repository's settings files, or that pointed cloud sessions at another host through `GH_HOST` or `GH_REPO`, need to move those values to one of the places that still accept them.